**Voice mode in the Claude apps**

Voice mode is the feature of the Claude apps that lets a person hold a complete spoken conversation with Claude. The person speaks instead of typing a prompt and listens to Claude's voice response instead of reading a written one. This makes Claude easier to use when a person's hands are busy. Turning on voice mode does not tie a chat to speech, because the user can switch between text and voice within the same conversation.